**Matching commits to the user without sending the email**

Matching commit authorship for a Claude Code user relies on their email address, which is taken from `user.email` and used alongside `git log` in each repo. That address stays local and is never sent. Before any of this, the directories mentioned in the session history have to be sorted into repos and non-repos, which is done by running `git rev-parse` in each one. The Receipts plugin for Claude Code follows this procedure when it builds its impact report.